Pinning an older release is not an option for Rust developers who call Claude models numbered 4.6 or lower on Amazon Bedrock, since the Anthropic Rust SDK has no release from before API version `2026-10-21`. After running `cargo add anthropic --features bedrock` and `cargo add tokio --features macros,rt-multi-thread`, the developer changes a header on the client instead. The value to send is `bedrock-2023-05-31`, and the header that carries it is `anthropic-version`.